**Q: My project folder isn't under version control yet. Is that a problem for the single-agent-loop skill, and what ends up committed?**

It is handled. Anthropic's single-agent-loop skill (anthropics/single-agent-loop-kit) puts each change on its own branch or commit, so when the folder is not a git repository it has Claude run `git init` and commit the starting state first, with the person's okay. The `single-loop/` folder, which holds the plan file `single-loop/PLAN.md`, is committed along with it so that the plan travels with the code. Eval results and traces are kept out of git unless the team wants them shared. If the repo ignores the `single-loop/` folder, Claude says so at the first check-in.